A user who asks Claude in everyday wording about their Realize accounts, campaigns, performance data or conversion tracking needs that request matched to the correct Realize MCP tool or tools. Within the Realize Plugin, listed on claude.com, this routing belongs to realize-analyst, the part intended for natural-language questions on those four subjects.